**Troubleshooting a Filesystem Server missing from Claude Desktop**

The Filesystem Server is a local Model Context Protocol (MCP) server that Claude Desktop starts from its configuration file, `claude_desktop_config.json`. When this server or another local MCP server does not show up in Claude Desktop, work through five steps:

1. Restart Claude Desktop completely.
2. Check the syntax of `claude_desktop_config.json`.
3. Confirm that the file paths in it are valid and absolute, not relative.
4. Look at the MCP logs to see why the server is not connecting.
5. Run the server manually from the command line and watch for errors.